**Q: I've merged our organization policy into `claude-config`. How can I tell that it works, and how do I switch it from watching to enforcing?**

Test it first. The organization policy is the `.claude/approvals.yml` whose Claude Approvals rules apply across your GitHub organization. Pick a repository that has the Claude GitHub App installed and no policy file of its own, open a pull request that changes a file the rules match, and look for the **Claude Approvals** check.

Enforcement takes two more steps. In `claude-config`, delete the `mode: observe` line if the file has one, because in observe mode the check shows what the rules would decide instead of enforcing them. Then require the check in each repository that the rules match.